`order` accepts two values, `asc` and `desc`, on those Claude Managed Agents (beta) list endpoints that support sorting. Every pagination cursor encodes the `order` of the request that produced it. Sending that cursor as `page` along with a different `order` gets a 400 response. The restriction applies to `order` alone: filters and `limit` are free to differ from one paginated request to the next. With a cursor produced under `order=asc`, these query strings behave as marked:

```
?order=asc&limit=50&page=<cursor>    allowed, even if limit changed
?order=desc&limit=50&page=<cursor>   returns 400
```